A mentor for a school robotics team is building a helper that lets Claude adjust the robot's code on the team laptop. She has spent an evening debating what to call her file-changing function and which arguments it should take.

That design work is already done for the client-side tools that Anthropic provides on the Claude API, such as text editor for files and bash for shell commands. Anthropic defines the tool's name, its schema and the pattern in which Claude uses it, so the developer does not invent them. Anthropic also provides reference implementations.

What stays with the mentor is execution. "Client-side" means that her harness, the program that receives Claude's tool calls, carries out each one. When Claude asks to edit a motor-control file, her code on the laptop makes the change.